**Users and groups**, inside the Claude application in Microsoft Entra ID, is where admins assign the people or groups who should have access to Claude. The assignment limits two things: only assigned people and groups are provisioned into Claude, and only they are allowed to sign in through single sign-on (SSO). The step applies to Team plans, Enterprise plans, and Console organizations that use Entra ID as their identity provider.